Can Claude Opus 5.6 or Claude Fable 5.2 keep responding during a slow tool call on Microsoft Foundry (hosted on Azure)? Neither is supported there, and the same goes for the other Fable models and all Mythos models. The Azure-hosted offering supports Claude Haiku 5.5, Claude Sonnet 5, 5.5, and 5.6, and Claude Opus 4.8, 5, and 5.5. Microsoft Foundry (hosted on Anthropic) has a longer list that includes Opus 5.6 and the Fable and Mythos models. Both lists concern async tools on the Messages API.